**Claude wrote half my report and then refused. Do I lose the fallback credit because I use Resumable Messages?**

You don't. When Claude refuses a request that enables Resumable Messages, a beta feature of the Claude API, another model might be able to take over the turn. That includes a refusal partway through, as with your half-written report. The resumption token returned with the refusal replaces the fallback credit token, and it gives you the same credit.

One caution applies if you already handle refusals in your code. At a `refusal` stop, or when the request uses server-side fallback, the Resumable Messages rules win wherever they differ from the general refusals and fallback rules.